Spelled exactly, the required beta header value for the Claude Managed Agents API is:

```
managed-agents-2026-04-01
```

Cloud environments need it. A cloud environment is a sandbox configuration with `type: cloud` that you create once and then reference by ID whenever you start a session. Managed Agents is in beta, and a beta header is what gives access to a feature before it becomes part of the standard API.